The 128K max output listed for Claude Fable 5.1 refers to the synchronous Messages API. A higher ceiling of 300k output tokens exists in beta on the Message Batches API, enabled by this header:

```
output-300k-2026-03-24
```

Nine models support it: Claude Opus 4.6, Opus 4.7, Opus 4.8, Opus 5 and Opus 5.5; Claude Sonnet 4.6, Sonnet 5 and Sonnet 5.5; and Claude Haiku 5.5. Claude Fable 5.1 is absent from that list, as are Claude Fable 5.2, Claude Opus 5.6 and Claude Sonnet 5.6.